**Q: If we screen someone a second time, they keep their original ID under the NIH-FDA template's sample wording, don't they?**

Yes. The example text in Section 5.4 Screen Failures of the NIH-FDA Phase 2/3 clinical trial protocol template says: "Rescreened participants should be assigned the same participant number as for the initial screening." The example attaches a condition to rescreening itself. It is allowed for individuals who did not meet the participation criteria because of a modifiable factor, and the placeholder `<specify modifiable factor>` asks the protocol writer to name that factor. This wording is a guide to customize as needed. The template comes with the clinical-trial-protocol skill in Anthropic's anthropics/healthcare GitHub repository.